Midway through a listening study, a researcher in a speech lab realizes she uploaded the wrong batch of synthesized clips. She wants to halt the study and remove the mistaken audio file.

The Woodstitch — Human TTS & Voice AI Evals plugin, listed in the Claude marketplace, has a tool for each part of that. `cancel_eval` stops a study. `delete_file` deletes an uploaded file. She would use the first to end the evaluation running on the wrong clips and the second to get rid of the file she uploaded by mistake. Both belong to the group of Woodstitch tools that act on the user's account, alongside `create_eval` and `start_eval`. Woodstitch studies are the ones in which paid human listeners judge text-to-speech audio blind, using methods such as pairwise preference or human-vs-AI detection.